Lena keeps a second terminal window beside Claude Code, running a homemade script that displays notes about her session. She would prefer that display inside Claude Code, along with a slash command of her own.

A mod is the right fit. A Claude Code mod is a set of functions in a plugin, written in JavaScript or TypeScript, that Claude Code calls in its own process. It can change tool calls, prompts, commands, turns, and what the interface draws. Pick one when you want a pane, a band above the prompt, a custom command, or to rewrite an event.

Lena can describe what she wants in a Claude Code session and have Claude write the mod. A small one has three files: `.claude-plugin/plugin.json`, `hooks/hooks.json`, and `hooks/register.js`. In the terminal she needs Claude Code v2.1.287 or later.